**The `caller` field (`ToolUseCaller`)**

`caller` is a field on the browser tool use blocks of the Claude Messages API, the `"tool_use"` objects whose `toolset_name` is `"browser"`. Its type is `ToolUseCaller`, and it identifies which party invoked the tool call. There are two possibilities: the model made the call directly, or a server tool made it on the model's behalf. Blocks such as `BrowserNavigateToolUseBlock` and `BrowserNewTabToolUseBlock` declare it the same way:

```
caller: ToolUseCaller
```